**A saved change that hasn't shown up**

In the middle of a long refactoring session, Ingrid edits `~/.claude/settings.json` so that her desktop alerts her when Claude Code is waiting for input. She saves the file, waits a minute, and types `/hooks`, but the new entry isn't in the menu.

What she added is a `Notification` hook, a shell command that Claude Code runs on that event, and `/hooks` opens the browser that lists hooks. Claude Code normally picks up edits to settings files automatically, so a restart isn't a routine step. If the hooks haven't appeared after a few seconds, the file watcher may have missed the change. Restarting the session forces a reload, so Ingrid restarts and runs `/hooks` again.

Should the hook still be missing, she can check that the JSON is valid and that the file is in the correct location.